**Who decides where a citation starts and ends?**

*A teammate says custom content documents let us set the boundaries ourselves, while search results get chunked automatically. True?*

Only the first half is right. In the Claude API, `search_result` blocks follow the same model as custom content documents in the Citations feature: you divide the content into text blocks, and that division sets the citation boundaries. Citations then refer to your blocks by index. For search results, the `search_result_location` citation does this with `start_block_index` and `end_block_index`, and `cited_text` contains exactly the text of the blocks in that range. Small, focused blocks give narrow citations, and a single large block means the full text comes back each time.